`server.registerTool` adds a tool to an MCP server in the TypeScript SDK. It takes a name, a config object with `description`, `inputSchema` and `annotations`, and an async handler. The `inputSchema` is an object of zod fields, read-only tools set `readOnlyHint: true`, and the handler returns text content. The `build-mcp-server` scaffold shows it this way:

```typescript
server.registerTool(
  "search_items",
  {
    description: "Search items by keyword. Returns up to `limit` matches ranked by relevance.",
    inputSchema: {
      query: z.string().describe("Search keywords"),
      limit: z.number().int().min(1).max(50).default(10),
    },
    annotations: { readOnlyHint: true },
  },
  async ({ query, limit }, extra) => {
    const results = await upstreamApi.search(query, limit);
    return {
      content: [{ type: "text", text: JSON.stringify(results, null, 2) }],
    };
  },
);
```